A C# smart-home controller inspects each block in Claude's reply to see whether the model wants to call a tool such as the light dimmer. Its string comparison broke when the `Anthropic` package moved from v12 to v13.

A union class, such as `ContentBlock` or `RawMessageStreamEvent`, holds one of several variants, and its `Type` says which. In v12 that property was a `JsonElement`. In v13 of the Anthropic C# SDK it is an `ApiEnum<string, T>`, where `T` is an enum with one member per variant:

```csharp
// v12
if (block.Type.GetString() == "tool_use") { }

// v13
if (block.Type.Value() == ContentBlockType.ToolUse) { }
```

When the controller logs block kinds, `block.Type.Raw()` is the better call. It returns the underlying string, including one for which this SDK version has no enum member.